One parent code is enough to retrieve a whole family of standards from the Learning Commons Knowledge Graph: searching for `2.OA` yields `2.OA` plus every `2.OA.*` entry. Searching for a leaf, like `3.NF.A.1`, yields just that standard. Both results follow from prefix matching, in which a code matches itself and whatever sits beneath it. This is how the `k12-lesson-differentiation` skill in anthropics/k12-teacher-skills describes the code mode of `find_standard_statement`:

```
find_standard_statement(code=<code>, academicSubject="<subject>")
```